`claude_code_self_hosted_runner_info{runner_id,version,client_label}` is a Prometheus series from the Claude Code self-hosted runner, the process that executes cloud sessions on your hosts. Its value is always `1`, and its labels make it useful for fleet inventory and for detecting version drift. Two related series describe load: `claude_code_self_hosted_runner_capacity` reports the configured `--capacity`, and `claude_code_self_hosted_runner_active_sessions` reports how many sessions are running now. Self-hosted environments are a public beta for Team and Enterprise plans.